**I heard the Graphify plugin for Claude has tools for change impact, memory and workspaces on top of the code search ones. Is that true, and what are they called?**

It's true. Among the 24 tools in the Graphify plugin's listing are these nine:

```
graphify_impact
impact_and_risk
graphify_tests_for
recall
remember
memories_about
list_repositories
list_workspaces
set_workspace
```

Their names line up with features Graphify describes: investigating a change's likely impact, locating related tests, repository memory for saved decisions and notes, and workspace selection. Each comes with a condition. Impact and test results do not guarantee complete coverage, memory features depend on your workspace plan, and selecting a workspace can change your account default.